**Identifying a renamed IAM user on a Bedrock agent**

After an IAM user is renamed, the user has a new ARN, while the ARN recorded on a Claude Managed Agents agent on Amazon Bedrock (beta) reflects the moment the request was made. The two may therefore differ. The value that survives a rename is the unique ID, `iam_user_id`, which appears next to `arn` when the agent's `created_by` field has the type `iam_user_actor`.